**What words does the incident-investigate skill use for how sure it is, and what do they attach to?**

The finding format of the `incident-investigate` skill, in the claude-tag-oncall plugin, uses five terms for certainty: confirmed, probable, possible, unlikely and ruled out. They apply only to the cause of an incident. Claude might describe a deploy as the probable cause or report that a suspected dependency is ruled out, but it is not meant to label a severity level "probable". Severity is handled differently: the skill has Claude state it as a guess in the org's own terms, along with the one fact that would move it up or down, with no confidence scale or percentage attached.